A shell script at a bike-share operator passes a command-line option straight into a URL. Someone types `all` to see every cap on the support-bot workspace, the request goes out with `include_inherited=all`, and a 400 error comes back.

On the Rate Limits API's workspace list endpoint, `/v1/organizations/workspaces/{workspace_id}/rate_limits`, the `include_inherited` query parameter accepts only a boolean, and any non-boolean value returns a 400 error. The working request is:

```
GET /v1/organizations/workspaces/wrkspc_01JwQvzr7rXLA5AGx3HKfFUJ/rate_limits?include_inherited=true
```

The parameter is optional and defaults to `false`. Leaving it out returns only the workspace's overrides, meaning the limits stored on the workspace itself, while `true` adds the values inherited from the organization. The script should translate its option into `true` or `false` before building the URL. The endpoint belongs to the Claude Admin API and needs Admin API credentials; keys scoped to a single workspace don't work.